After a successful AI pilot, the head of IT at a regional retailer in Japan wants to move into real daily use. He would prefer to work in Japanese, pay in yen and avoid signing up a new supplier.

Anthropic said its reseller program for the Claude Partner Network is meant to help with these things. In Anthropic's description, the program would help businesses work with partners in their local languages and currencies, and through existing contracts with the authorized partners they already work with.

The reasoning Anthropic gave is that businesses have long relied on trusted local partners to adopt new technologies, and that those moving AI into production need partners with deep technical expertise and strong support behind them. If one of the retailer's current suppliers is an authorized reseller, he can ask about buying Claude through the existing contract.